A contributor to one of the Model Context Protocol (MCP) SDKs wants to change how that single library's contributors make decisions among themselves. Seeing the word "governance" in a group's name, Dmitri prepares to send his proposal there.

Per-SDK governance is owned by the SDK Working Group, so that is where his proposal belongs. The MCP Governance Working Group lists per-SDK governance as out of scope, and its own work concerns project-wide governance processes and documentation. The two groups are still connected: they coordinate on the boundary between project-wide governance and per-SDK governance. If Dmitri's proposal touches both his SDK's arrangements and a rule that applies across the whole MCP project, it sits on that boundary. For the part that concerns only his SDK, the SDK Working Group is the owner.